**Empirical evaluation of a legal summarization prompt for Claude**

An empirical evaluation is a systematic test of the summaries that a prompt produces, built around the success criteria the team has defined. For legal summarization on the Claude API, it combines quantitative methods with qualitative ones, and its results guide prompt optimization before production. Prompts often need this kind of testing and tuning before they are production ready. Five metrics are candidates for inclusion: ROUGE scores (overlap with an expert's reference summary), BLEU scores (precision of n-gram matches), contextual embedding similarity (closeness in meaning), LLM-based grading (scoring against a rubric) and human evaluation by legal experts.